Anthropic's two automated cost searches on tau2-bench retail, both on earlier models, ended differently. The first began at Claude Opus 5 and found Claude Sonnet 5 at `low` effort, 61% cheaper and within 2 points. Effort and model changes produced the savings, and prompt edits brought no durable gain. Its pass rate stayed inside the preset band by only a fraction of a task and ended below the search's own stricter floor. The second search, started from the lower-cost model at its default effort, kept nothing.